A developer who needs a simple speech-to-text pipeline built on audio captured from a Zoom Video SDK session is the intended user of a capture-then-recognize pattern. In that pattern, raw audio is captured for each user (if supported) and handed to ASR, short for automatic speech recognition. The recommendation for this case comes from the Linux transcription example of the Video SDK skill, part of the partner-built Zoom plugin in the GitHub repository anthropics/knowledge-work-plugins.